Hundreds of comments have piled up for Lindiwe, a developer who maintains a scheduling app. She has been color-coding them in a spreadsheet, yet she cannot tell whether the angry message about calendar colors reflects a widespread complaint or one loud person.

This is a task for Claude, which can analyze user feedback to find recurring themes and pain points. The purpose is to separate meaningful patterns from noise, the distinction that her color-coding has failed to reveal. Lindiwe can give Claude the collected comments and ask which themes recur and which pain points users keep raising, then check whether calendar colors is among them. On Claude Academy's Claude page, the matching entry under "Try a task" is "Analyze patterns in user feedback."